**Q: I see MCP's messages defined in both TypeScript and JSON Schema. Which one is authoritative?**

The TypeScript schema is. For the Model Context Protocol (MCP) specification 2026-07-28, the full protocol is defined in `schema/2026-07-28/schema.ts` in the modelcontextprotocol/specification repository on GitHub. That schema is the source of truth for all protocol messages and structures.

The JSON Schema version, `schema/2026-07-28/schema.json` in the same repository, is automatically generated from the TypeScript. It exists for use with automated tooling. Consult `schema.ts` when you need the definitive form of a message or structure, and use `schema.json` when a tool takes JSON Schema as input.